**HTML comments in CLAUDE.md**

Block-level HTML comments in a CLAUDE.md file are removed by Claude Code before the file's content is injected into Claude's context:

```markdown
<!-- maintainer notes -->
```

That makes them a place for notes to human maintainers that cost no context tokens. Two exceptions apply. Comments inside code blocks are preserved, and when the CLAUDE.md file is opened directly with the Read tool, its comments remain visible.